**Q: Our Agent SDK dependencies were pinned a while ago. Before I add the setting that strips per-user context out of the preset's system prompt, which versions do I need?**

That setting is `excludeDynamicSections`, and the minimum depends on the language. For the TypeScript Claude Agent SDK, you need `@anthropic-ai/claude-agent-sdk` v0.2.98 or later. For Python, you need `claude-agent-sdk` v0.1.58 or later, where the key is spelled `exclude_dynamic_sections`. On a supported version, set it on the `claude_code` preset object, and the per-user context moves into the first user message so that identical configurations can share a prompt cache entry. The SDK ignores the option when you pass a custom prompt instead of the preset.